To budget a move to a more capable Claude tier, the developer of a genealogy research helper borrowed a token-savings percentage from someone else's experiment and typed it into his forecast as a constant.

That percentage should not be treated as a constant. Smarter tiers do tend to spend fewer tokens per task, but how many fewer depends on the workload regime and on the particular pair of models compared. The token economies measured so far are also single-draw readings. They indicate a direction and say little about magnitude.

Such evidence still has a use in a Claude API cost search. During the cost-plausibility screen, which filters model tiers before the model × effort grid is tested, measured or reported evidence that a tier closes its price gap in his regime keeps that tier in the grid. The actual saving then gets measured on his own eval.